A general counsel at a logistics company suspects that the published rules on AI use have fallen behind what her team has actually approved. She wants to know which saved files a check would look at.

The policy-monitor skill in the ai-governance-legal plugin (GitHub repository anthropics/claude-for-legal) has a sweep mode for this. It runs with no argument or with `--sweep`:

```
/ai-governance-legal:policy-monitor
```

In a sweep, the skill tells Claude to read four kinds of saved output for policy drift, meaning a gap between the AI policy and practice:

1. AI Impact Assessments (AIAs).
2. Triage results with CONDITIONAL or APPROVED outcomes.
3. Vendor AI reviews that were signed or approved.
4. Updates to the use case registry, the list of approved, conditional and never use cases.

These matter because each approved AIA or triage result represents a new commitment that the policy may not have caught up with.